**Before we move from the Claude API to Google's managed Claude offering: do structured outputs, fast mode and Resumable Messages carry over?**

All three are supported on Claude Models on Google Cloud (Google managed), two of them with conditions. Resumable Messages is in beta, and fast mode works only on supported models. Structured outputs is supported as well.

The supported set also includes the Messages API, prompt caching, thinking, tool use and citations. That list isn't exhaustive, and each feature's page in Anthropic's documentation shows whether this offering supports it. Check the gaps too: the Files API, the Message Batches API, the MCP connector and Claude Managed Agents are among the things it doesn't support.